**How to read a solicitation for disqualifiers**

These steps follow the first two checks in the go/no-go reference of grant-rfp-writer, a skill in Anthropic's Small Business plugin. A solicitation is the funder's or agency's published call for bids.

1. **Test the eligibility items.** The reference calls these hard stops, and a single miss ends the bid. Check entity type, then registration status (SAM.gov active and unexpired, UEI issued, state charity registration current). Check whether the work is set aside, meaning reserved, for 8(a), HUBZone, WOSB, SDVOSB or small business. Finish with the size standard for the stated NAICS code, geography, and prior award status, since some programs exclude current or recent grantees.

2. **Take the eligibility wording literally.** The sentence "Eligible applicants are units of local government" shuts out a nonprofit that partners with one. Partnering is sometimes the answer, but it makes a different bid with a different lead.

3. **Find every "shall," "must," and "will be required to."** Requirements phrased this way are disqualifiers, not preferences. The ones that commonly end bids are past performance thresholds, licensing, bonding (bid, performance and payment), insurance, facility or personnel clearances, named key personnel, a DCAA-adequate accounting system for some cost-reimbursement work, and match or cost share. Clearances have long lead times and are frequently fatal to a first-time bidder.

4. **Separate "must" from "should."** According to the reference, evaluators are usually required to reject a bid that misses a "must," while they are merely allowed to score down one that misses a "should." Reversing the two either kills a winnable bid or wastes an evening on a dead one.